The Zoom plugin's authentication pattern for the Meeting SDK on Electron includes this guardrail: "Do not persist SDK secret or signing logic in Electron bundle." Both the secret and the code that signs the Meeting SDK JWT (JSON Web Token) therefore stay out of the packaged Electron app. The JWT is generated on the backend instead. The plugin is partner-built and sits in Anthropic's knowledge-work-plugins GitHub repository.